To give a generative artwork what the instructions call its soul, Claude is told to look for the subtle conceptual thread in the original request before implementing anything. That thread then goes into the algorithm as a subtle, niche reference, carried by parameters, behaviors and emergence patterns. The computational language comes from a different place, the algorithmic philosophy that Claude writes first as an aesthetic manifesto. Anthropic's algorithmic-art skill, part of the anthropics/skills repository on GitHub, marks this as a critical step and names it "deducing the conceptual seed".